**What's the smallest valid record for a single run in hillclimb's `results`, and what else is allowed on it?**

A single run is a `RepResult` in the hillclimb state schema (v2), and `scores` is its only non-optional field. It maps metric ids to numbers, so `{ "scores": { "correct": 1 } }` is a complete record. The full shape has eight fields:

```ts
{
  rep?:         number,
  status?:      string,
  scores:       { [metric_id]: number },
  explanation?: { [metric_id]: string },
  model?:       string,
  perf?:        { [perf_field_id]: number },
  attachment?:  string,
  transcript?:  Turn[],
}
```

`rep` is the repetition number. It counts from 0 and defaults to the record's index in the array, so you can omit it when the reps are already listed in order. These records live in each `Example`'s `results`, in one array per variant id.